A Go developer who wants to inspect each tool call from an outer loop and reject some of them will find that this approach fails with the Claude API's automatic tool loop. The tools always run, and the assistant message and the tool results are added without the caller's involvement. This is the behavior of the Go SDK's beta tool runner, `BetaToolRunner`, from the `toolrunner` package. Denials belong in the handler, the function that implements the tool.